Rows written by one case and still present when the next case begins can change the second case's score in an eval of a Claude agent. Files, env vars, cached results and git history carry over in the same way, and they can also feed the agent hints or tie the results to execution order. Starting each (case, rep) pair, one repetition of one case, from scratch removes these effects. The requirement is clean, isolated state per trial.